Billable code execution can't be charged to a linked customer on Claude Platform, so a request that uses it has to be sent as your operator service account, like any other request that you pay for. The same account handles every endpoint other than the Models endpoints, `/v1/messages/count_tokens`, `/v1/chat/completions` and `/v1/messages`. Only those accept the per-customer OAuth access token that Linked billing, in beta, provides.